**Changing an agent's persona or rules once the session has started**

*My app learns things after a Claude Managed Agents session begins, like which tone the user prefers. How do I make that stick, and must I resend it on each turn?*

Send it once as a `system.message` event. This event appends system-level context to the session, and its content applies to the accompanying turn and all subsequent turns, so repeating it is unnecessary.

Three uses fit it well: introducing a different persona, revising constraints, and supplying context fetched at runtime, such as the user's timezone, that should shape behavior going forward. The top-level prompt in the agent definition's `system` field remains in place. The agent's primary model must support the event; Claude Opus 4.8 and later do, and Claude Sonnet 5 does not.